**Where in the Claude Console do I edit my agent to add the AWS role for scheduled runs? I can't find the setting.**

You can't find it because the Claude Console can't set it. On Claude Platform on AWS, the `execution_identity` field names the IAM role that scheduled runs use to create their sessions, and you can set that role only at the moment you create the agent.

An existing agent without a role can't gain one later. Create another agent with `execution_identity` set, then use that new agent for your scheduled deployment, the beta Claude Managed Agents feature that starts sessions on a cron schedule. Creating a deployment for the agent with no role returns a 400 error.